Forward compatibility, for code consuming the Claude Compliance API Activity Feed, means tolerating what the code has not seen before. An unknown value in an activity's `type` is passed through, and so is an unknown `actor.type`. Fields that the handler does not expect are ignored. Written this way, the integration continues to run when Anthropic ships new activity types.